# How to enable a federation rule for a workspace with the Claude API

A workload identity federation rule is switched on for a particular workspace by calling the Add Federation Rule Workspace endpoint of the Claude API: `POST /v1/organizations/federation_rules/{federation_rule_id}/workspaces`.

**Step 1: Get the right credential.** The call needs an OAuth access token carrying the `org:admin` scope. You can obtain one by running `ant auth login --scope org:admin`, or through a workload identity federation rule. An Admin API key will not work here, because this endpoint does not accept it.

**Step 2: Collect the two IDs.** The rule's ID goes into the URL as the path parameter `federation_rule_id`. The workspace is named in the JSON body by the string field `workspace_id`, which takes the workspace's tagged ID, such as `wrkspc_01AbCdEfGhJkLmNpQrStUvWx`. Confirm that the rule and the workspace are both part of your own organization, since the endpoint requires that of each.

**Step 3: Send the request.**

```bash
curl https://api.anthropic.com/v1/organizations/federation_rules/$FEDERATION_RULE_ID/workspaces \
    -H 'Content-Type: application/json' \
    -H 'anthropic-version: 2026-10-21' \
    -H "Authorization: Bearer $ANTHROPIC_API_KEY" \
    -d '{
          "workspace_id": "wrkspc_01AbCdEfGhJkLmNpQrStUvWx"
        }'
```

The variable name `$ANTHROPIC_API_KEY` can mislead: the value sent after `Bearer` has to be the `org:admin` OAuth access token from step 1. The `anthropic-version` header is optional on this endpoint; the example sets it to `2026-10-21`.